**Q: Tokenized Anthropic shares or a forward contract: worth anything?**

Possibly nothing. Anthropic warns that any third party claiming to sell its shares to the general public is likely offering an investment that may have no value. The form of the deal does not change the warning, which covers direct sales, "forward contracts," tokenized securities and other mechanisms alike. The reason is Anthropic's transfer restrictions: under its bylaws, a sale or transfer of Anthropic stock, or of any interest in that stock, is void unless the Board of Directors approved it, and Anthropic will not recognize it on its books and records. Get independent legal and financial advice before buying either product.